**My refused Claude request ran with `speed: "fast"`. Carry it over to the fallback model?**

*We use fast mode for latency and would like the retry to stay quick while still redeeming the credit token.*

That depends on the model you retry on. Under fallback credit (beta), `speed: "fast"` may remain on the retry only where the fallback model has fast mode. If it doesn't, take the field out. Removing it is always allowed and doesn't stop the token from `stop_details.fallback_credit_token` from redeeming.

The rule runs one way. A retry can lose `speed: "fast"`, but it can't gain it: when the refused request didn't set it, the retry can't add it, even on a model that offers fast mode.